`enum` and `const` are JSON Schema keywords that restrict a parameter to listed values or to one fixed value. In a Claude API tool that uses strict tool use (`strict: true`), neither may contain protected health information (PHI). Their values become part of the compiled schema, which the API caches without the PHI protections given to prompts and responses. This property from a Python tool definition shows the kind of list that ends up in the cached schema:

```python
"passengers": {
    "type": "integer",
    "enum": [1, 2, 3, 4, 5, 6, 7, 8, 9, 10],
},
```